Transparency, accountability, and worry about depending on AI are three topics that a small company's AI use policy can cover. Owners and staff who want to write a brief, honest policy of this kind, and to try all four competencies of the 4D Framework (Delegation, Description, Discernment, Diligence) on an actual task from their operations, do both in Claude Academy's "AI Fluency for small businesses."